The finance lead at a small startup has told Oleksandr that the agent he built on Claude needs to cost less to run. He worries that cutting spending blindly will make the agent fail more tasks. The Cost optimization recipe in the Claude Cookbooks, Anthropic's repository of code and guides at anthropics/claude-cookbooks, treats the two concerns together. It works through a cost optimization checklist on an agent and measures two quantities: pass rate and cost per task. The aim is to find the Pareto-optimal configuration, one where neither measure can be improved without worsening the other. Because the recipe tracks pass rate next to cost, it speaks directly to Oleksandr's worry. The notebook is `cost_optimization/cost_optimization.ipynb`, listed in the README's Advanced Techniques category.